**Decision guide: the lowest Anthropic Python SDK version for your Messages features**

Teams that call Claude from Python often want the oldest SDK release that has what they need. Work down this list and keep the highest version that applies.

**Do you set or read speed?** The `speed` parameter on Messages and the `usage.speed` field were added in version 1.15.0 (2026-10-15). This release is still on the 1.x line.

**Do you inspect thinking types in model capabilities?** Version 1.15.0 also added `between_tools` to those thinking types.

**Do you need API version 2026-10-21?** Support for it came in version 2.0.0 (2026-10-21), the major release that followed 1.17.0. It was flagged as a breaking change, so this answer carries the most upgrade work.

**Do you use message threads?** They were added in version 2.2.0 (2026-10-23). Because 2.2.0 comes after 2.0.0, choosing threads also means crossing the major-version boundary.

**Do you use `claude-fable-5-2` or `claude-mythos-5-2`?** Version 2.7.0 (2026-11-09) added both models to the SDK.

Two examples show how the answers combine. A service that only wants `speed` and `usage.speed` could stay on 1.15.0 through 1.17.0 and postpone the breaking change. A new chat feature built on message threads with `claude-fable-5-2` lands on 2.7.0 or later, since that release is the first to include both the model and thread support.